**How Claude Code applies a `modelPricing` row**

An `overrides` row in the managed `modelPricing` setting gives Claude Code (v2.1.242 or later) the rates for one model, and Claude Code uses them exactly as written. It adds neither the fast-mode surcharge nor the US-only-inference rate. The one thing applied on top is `multiplier`, when you set it. Here every figure, including those from the Sonnet 4.6 example row, is reduced by 15%:

```json
{
  "modelPricing": {
    "multiplier": 0.85,
    "overrides": {
      "claude-sonnet-4-6": {
        "input": 2.4,
        "output": 12,
        "cacheRead": 0.24,
        "cacheWrite": 3
      }
    }
  }
}
```